**invoice-chase: PayPal 429 errors and the default query**

The invoice-chase skill in Anthropic's small-business plugin reports that PayPal's MCP connector, through which transactions are queried, rate-limits aggressively when the requested date window is wide. The result is a 429 rate limit error, and the most common cause is querying 14–30 days of transactions in a single call. The fix, which is the workflow's default, is a 7-day window ending today combined with a filter for settled transactions only:

```
transaction_status: S
```